**Why did my simple question come back with no thinking block?**

*Adaptive thinking is on. I asked Claude for a capital city and got only the answer. Bug?*

That is expected. Under adaptive thinking on the Claude API, Claude weighs two things for each request: how complex the input is, and whether reasoning would make the answer better. A factual question can receive no thinking block (the part of the response for Claude's reasoning) at all, while a multistep problem gets a long one.

One test at the default effort level shows the spread. A question about a capital city used 0–6 thinking tokens, and a pricing problem with two options used 90–163. Those figures come from a single test, so read them as an illustration of the gap.